Who actually calls the tool when an agent in Claude Managed Agents keeps working through a slow operation? In a session with async tools (beta) it isn't the agent, which can't invoke built-in tools, MCP tools or custom tools directly. It writes a short piece of code to call them, Anthropic's servers run that code, and the agent continues while calls of all three kinds proceed. That short piece of code is called a script.